Grouping by `account_id` in the legacy Usage and Cost API's usage report attributes Claude Managed Agents (beta) session usage to people: the value is the ID of the member who started the session. Two launch paths are covered. One is starting the session in the Claude Console, and the other is starting it with a personal key that is scoped to a single workspace. Sessions started by a deployment or with a workspace key are not covered, and their `account_id` is `null`.